A tooltip on the **Failed** label that blames the server's setup points you to the server log of your self-hosted Claude Managed Agents deployment. That label appears when the setup stopped a risk detection check and a previous check had completed. Without a completed check before it, the page reads "Last check couldn't start". Search the log to learn which part of the setup is responsible. One example is having `gateway` as the value of `inference.provider`.